# Decision guide: build, ask or omit

The `/pre-meeting` skill in Anthropic's Claude for Financial Advisors plugin can save a household's holdings to a portfolio analytics platform, for example BlackRock Advisor Center, so that risk analytics can run. These questions decide what the skill has Claude do.

**Is the platform connected?** If not, nothing is saved and no save question is asked.

**Will an already saved portfolio be analysed?** Then the run writes nothing, so it asks for no save.

**Are the household's own holdings in hand?** Three origins qualify: the portfolio platform, the custodian where it supplies the shared figures, and a file or paste from the advisor. To these may be added only a proxy or exclusion the advisor named for a position that wouldn't resolve. With none of them, there is nothing to build from, so the analytics are omitted, Claude says so, and no save is requested. Filling the gap with sample, illustrative or stand-in positions is forbidden, whatever name or label they carry.

**Did the security search fail?** This is the lookup that resolves each position on the platform. A failed search is another run that saves nothing and therefore asks nothing.

**Has the advisor actually agreed to a save?** Several things resemble permission and are not. The skill lists the request for the prep itself, a prior "go ahead" that never mentioned saving, a request for risk or stress figures made before the advisor was told they need a save, and a standing instruction in their settings. Claude still asks in each case.

**Create or clone?** Create. The holdings get re-keyed and each position re-resolved either way, which removes the benefit of inheriting a previous prep's account structure. One create call replaces a clone, a rename and an update, and the clone tools choose their own names, forcing a second write for the dated name.